Turning a team's own pull requests into an eval set, meaning test cases that define what a correct result is for the team, is one task in Step 1 of Anthropic's article "The path to an AI-native SDLC." For help with that job, the article points to a command that was labeled beta at its publication on December 17, 2026:

```
/eval-builder
```